Claude Desktop v18.57950.1 (2026-12-08) added a restart notification for overdue updates. When the app was about to restart itself in order to install an update that was overdue, it showed the notification one minute beforehand. The addition was listed among the general changes of that release, not among those specific to Code or to third-party deployments.